`ant beta:worker` is a command of the `ant` CLI, the official command-line tool for the Claude Platform, and it has platform limits. It is not supported when the CLI is configured for Claude Models on Google Cloud (Anthropic managed), for Claude Platform on AWS, or for Claude in Microsoft Foundry. Running `ant auth status` beforehand shows whether one of those configurations is the one in use.